**From Node.js 18+ to 20+**

Node.js 18 met the minimum for v1 of the MCP (Model Context Protocol) TypeScript SDK, but the minimum rises to Node.js 20+ in v2. A project template can state a slightly tighter bound, and one that does so sets `"engines": { "node": ">=20.3" }` alongside `"type": "module"`. That template is the package.json in the Node/TypeScript MCP Server Implementation Guide (SDK v2), part of the mcp-builder skill in Anthropic's anthropics/skills repository.